Two MCP (Model Context Protocol) proposals miss a decision for different reasons: one was ready but did not fit on a full agenda, and the other was sent back for substantive revision. The first keeps the date that ranks it oldest-first against its peers, while the second gets a fresh one when its sponsor resubmits it. The value in question is the readiness date in the SEP review queue, and the rule comes from SEP-3398, accepted on 2026-10-14.